**Where new API keys come from**

An onboarding script for a Claude Console organization might handle invites and workspace access automatically and then need a fresh API key for a new project. That last step can't be done with an Admin API request, because key creation is not among the operations it offers. The place to issue a new key is the Claude Console, so plan for that step to happen there and outside the script.